**My impression is that spotting a vulnerability is only part of the problem, and a lot of the risk sits in how long the fix takes. Does Anthropic see it that way?**

It does. Anthropic's May 21, 2026 article on Claude Opus cybersecurity partners said that much of vulnerability exposure lives in the gap between finding a vulnerability and fixing it. The reason it gave is that triage, prioritization, patch testing and cross-team handoffs all take time. Closing that gap was one of three areas of partner work in the article, represented by Accenture's Cyber.AI, TrendAI Vision One, and Deloitte's Continuous Threat Exposure Management, each of which uses Opus.